The classic project keeps a role after a claude.ai upgrade archives it and creates an upgraded project in the new projects experience. Usage from chats and sessions that started before the upgrade still counts under the classic project and under its tags. Its ID also continues to work with the project tag endpoints, which are in beta.